Zero executed cases does not pass as success in the Code Modernization plugin; it is counted as a failure, just like a single differing or missing case. These rules apply to the equivalence check, which tallies cases executed, cases that are the same and cases that differ. The tallies are kept in `EQUIVALENCE.json`, one of the files inspected by the plugin's `modernize-status` command when it reports progress.